Lights, thermostats and blinds respond to a smart-home assistant built on Claude Opus 5.6. Its author keeps a list of stop reasons that block device commands and lets everything else through, so any value he forgot would still move real hardware.

On the Claude API the safer arrangement for a manual streaming tool loop runs the other way: execute tools only when `response.stop_reason == "tool_use"`. After the known cases have their own branches (`pause_turn`, `schema_enforcement_failed`, `end_turn`, `refusal`, `max_tokens`), whatever remains counts as an early stop and raises an error. In the Python SDK:

```python
response = stream.get_final_message()
tool_uses = [b for b in response.content if b.type == "tool_use"]

# ...branches for the known stop reasons...

if response.stop_reason != "tool_use":
    raise RuntimeError(f"stopped early: {response.stop_reason}")

for block in tool_uses:
    ...  # validate block.input, then run the tool
```

A `tool_use` block is the part of `response.content` in which Claude names a tool and supplies its input.